A platform engineer checks her sandbox gateway's settings before a demo. The check comes back clean, yet the gateway container keeps restarting.

The ISSUES.md file of the openshell-policy reference implementation, in Anthropic's claude-quickstarts repository, recorded this on NVIDIA OpenShell 0.1.2. The config was a v2 gateway config with `compute_driver = "docker"`, TLS on (`OPENSHELL_TLS_CERT`/`_KEY`/`_CLIENT_CA`) and `gateway_jwt`, but no `guest_tls_*` keys. The check that was run:

```
openshell-gateway --config … config preflight
```

Preflight exited 0. Starting the gateway then failed, because TLS under the docker compute driver needs `guest_tls_ca`, `guest_tls_cert` and `guest_tls_key`, and the container restarted in a loop. On 0.1.2, then, a clean preflight did not prove that this config could start. She should look for those three keys in `[openshell.gateway]` herself.